**Resolving a 409 `conflict_error`**

The Claude API uses `conflict_error`, status 409, for a request that clashes with a resource's present state. A concurrent modification of the resource is one example. Another is supplying a value that has to be unique but is already taken. The order of steps is to clear up the conflict first and retry the request afterward.